**Q: Tool names for donations in the Chariot plugin?**

The Chariot plugin for Claude, which manages a nonprofit's DAF donations and deposits, lists four tools with donation in the name: `create_donation`, `get_donation`, `delete_donation` and `count_donations`. Its marketplace listing also shows related tools for the money side of the workflow. These are `get_deposit`, `get_invoice`, `create_payment_source` and `get_dafpay_components`. All eight appear in the Tools list on Chariot's page in the Claude marketplace, where they are given by name only.